**Since `bash_20250124` is an Anthropic-defined tool, I figure the commands in the orchestration mode example are sandboxed. Can I just run it on my laptop?**

They aren't sandboxed. In Anthropic's orchestration mode example, which fans work out to parallel subagents through the Claude API, the bash tool is executed locally by the example's own code. Each command has the same permissions as the process that launched the script, so whatever that process is allowed to read or change, a command from the model can read or change too. The Python function that runs commands, `run_bash`, says as much in its docstring: "No sandbox: example code only." The handler does apply a 60-second timeout and truncate long output, but neither of those restricts permissions.